Every release at a bicycle-rental app ends with someone opening a terminal to push updated Claude agent files by hand. The lead developer would like a script to handle it, and she does much of her daily work in Claude Code.

The `ant` CLI covers both cases: it works in scripts and automation, and it can be used from Claude Code. Its `ant apply` command (CLI version 1.30.0 or later) syncs resource files to the Claude API. With no terminal, it prints the plan and stops, so her script passes a flag:

```bash
ant apply --dry-run .   # print the plan only
ant apply --yes .       # apply without confirmation
```

`--dry-run` exits 0 even when the plan is blocked, so that exit code is no safety check. The `.` matters as well: a bare `ant apply --yes` skips newly added files. She runs one apply at a time and commits the lockfile, `claude-lock.json`, afterward.